# Design note: a shared Claude Code setup for the team

**Context.** Each developer on the team already uses Claude Code for single prompts. The aim is to move to longer, less supervised workflows that the whole team shares. This note records where each kind of configuration goes.

**Instructions.** General guidance goes in CLAUDE.md. The file stays lean, since its purpose is to hold instructions that Claude actually follows.

**Procedures.** Anything the team repeats is packaged as a skill.

**Permissions.** The permission mode is chosen job by job, to fit the work being done.

**Mandatory rules.** Rules that can never be skipped are enforced with hooks, the Claude Code feature meant for non-negotiable rules. Hooks also take a second role in this design: they gate turns on real test results.

**Distribution.** Once the setup is trusted, it is packaged as a plugin. A plugin lets the whole team install the same Claude Code setup.

**Training.** The Claude Academy course Claude Code in Action covers each of these topics and is written for developers in this position: people who use Claude Code for single prompts and want longer, less supervised, team-wide workflows. It has two prerequisites. A learner should already be using Claude Code for single prompts, and should have basic familiarity with Git and the command line. Anyone joining the team without those should pick them up before starting the course.